**CA got revoked, MCP tunnel requests failing (Claude Enterprise). Will it clear up if we wait?**

No, waiting changes nothing. Once a certificate authority (CA) is revoked, every install that still uses it fails requests immediately, and the failures continue until one of two events:

1. An Owner (the Owner or Primary Owner role) adds that CA again.
2. You replace the CA on the affected install.

The first path depends on someone with an Owner role, while the second is work on your side. Before any future revocation, print the CA fingerprint for each install and compare it with the entries under **Certificates** on the tunnel's page. On a release before 3.0.0, ask your Anthropic account team for the fingerprint instead.